Which controls should a page-style tally of Compliance API Security posture results skip? First, everything whose `rating` is `descriptive`. Check that group before discarding it, because a control that could not be read lands there with `status` `not_evaluated`. Second, skip the entries that the Security posture page labels Descriptive and leaves uncounted although the API rates them `not_attested`. Their rating alone does not set them apart, so identify them by `status` `attestation_not_enabled`.